# Design note: deciding which Claude organization holds a Slack pairing

**Context.** Claude Tag runs `@Claude` in Slack through a pairing, the link between a Slack workspace or Slack Enterprise Grid and a Claude organization. This note concerns companies with several Claude organizations, for instance a parent and a subsidiary that has its own.

**Constraint.** A Claude organization can take on multiple Slack workspaces, but a given workspace or Grid answers to one Claude organization at a time.

**Recommendation.** Agree on the holder before connecting. A pairing can be moved later, but the move has a fixed order and has consequences.

**How a move proceeds.** The organization that holds the pairing acts first: one of its Owners must disconnect. As long as that hasn't happened, Claude Tag rejects the other organization's attempt and reports that the workspace is already connected to a different organization. When the pairing has moved, the previous organization's admins lose their reach over that workspace, because changes in their settings no longer apply to it.

**What a Grid-wide move costs.** The same order holds for a pairing that covers an Enterprise Grid: an Owner in the holding Claude organization disconnects the Grid, and only then can it move. Disconnecting deletes Claude-side data for every workspace that the Grid-wide pairing covered, so the loss spans all of those workspaces. What survives is on the Slack side, where messages Claude has already posted remain.